**Which Agent Proxy certificate files must not leave the VM?**

Private keys never leave the machine that runs Claude Code's self-hosted Agent Proxy (public beta): no file copied off the VM may contain `PRIVATE KEY`. Two files in `/etc/agent-proxy` hold such keys, `tls.key` and `interception-ca.pem`, so the proxy's CA script installs them at mode 600 under the `agent-proxy` owner. The `.pem` file is built from the interception CA's key plus its certificate:

```bash
cat interception-ca-key interception-ca.crt > interception-ca.pem
```

The remaining files, `tls.crt`, `serving-ca.crt` and `interception-ca.crt`, are certificates that the same script installs at mode 644.